**The `ConfigChange` hook in Claude Code**

`ConfigChange` is a Claude Code hook that runs for direct edits to settings files. It does not run for managed settings that arrive from MDM or from the claude.ai console. Managed settings are the ones an organization deploys to its users, and those two delivery routes reach a running session on a schedule rather than on save. A `ConfigChange` hook therefore sees file edits but not policy updates delivered in those ways.